Gateway sign-in fails for everyone in Natasha's pilot group at an energy company. Her authorization server reports `offline_access` as an unknown scope, although she never typed that word anywhere.

Claude Desktop on 3P added it. The `inferenceGatewayOidc` object has a boolean, `appendOfflineAccess`, that defaults to `true`. In access-token mode it adds `offline_access` to the scopes so that the identity provider returns a refresh token for silent refresh.

Natasha's case is the only one in which it should be turned off: the authorization server rejects that scope as unknown. She then adds the server's own refresh-token scope to `scopes`, next to the gateway's API scope:

```json
{
  "clientId": "<client-id>",
  "issuer": "https://idp.example.com",
  "bearerTokenType": "access_token",
  "appendOfflineAccess": false,
  "scopes": "<gateway-api-scope> <server-refresh-token-scope>"
}
```